**Three directions of media in the Zoom Video SDK for Linux**

The partner-built Zoom plugin in Anthropic's knowledge-work-plugins repository includes a video-sdk skill, and that skill's SDK architecture guide describes every Zoom Video SDK for Linux feature as three steps: get a singleton or helper, implement a delegate, then "Subscribe & Use". The third step divides into Pattern A (control your own streams via Helpers), Pattern B (receive data from others via Pipes) and Pattern C (inject custom data via Virtual Devices).

Pattern A works through helpers, which are feature-specific objects returned by the main SDK object. In C++, `getAudioHelper()` leads to `startAudio()` and `muteAudio(true)`, `getVideoHelper()` to `startVideo()` and `stopVideo()`, and `getShareHelper()` to `startShare()` and `stopShare()`. All of these calls act on your own audio, video or screen share.

Pattern B starts from another participant. A callback such as `onUserJoin` supplies an `IZoomVideoSDKUser*`, and the pipe taken from that user carries their stream to a delegate, an object whose callbacks the SDK invokes:

```cpp
IZoomVideoSDKRawDataPipe* pipe = user->GetVideoPipe();
pipe->subscribe(ZoomVideoSDKResolution_720P, videoDelegate);

IZoomVideoSDKRawDataPipe* sharePipe = user->GetSharePipe();
sharePipe->subscribe(ZoomVideoSDKResolution_720P, shareDelegate);
```

Video and screen share differ only in the getter and the delegate passed.

Pattern C supplies custom media through virtual devices, and it carries an ordering rule: the devices go on the session context before the join call.

```cpp
session_context.virtualAudioMic = new VirtualMic();
session_context.audioOption.connect = true;
session_context.audioOption.mute = false;
session_context.externalVideoSource = new VirtualVideo();

video_sdk_obj->joinSession(session_context);
```

Here `VirtualMic` implements `IZoomVideoSDKVirtualAudioMic` and `VirtualVideo` implements `IZoomVideoSDKVideoSource`.